`messages.{i}.content.{j}.thinking.signature: Field required` is a 400 `invalid_request_error` from the Claude API that points to a thinking block with no signature field. It appears when code rebuilt the block and left the signature out. Writing a thinking block by hand isn't possible, so there is no value to fill in yourself. Take the block that Claude returned in the response and send that one back.